The `version` attribute of a Claude Managed Agents agent begins at 1 in the Anthropic Terraform provider and goes up with each apply that changes the agent, since every change publishes a new version. Sessions choose among versions by what they name. With only the agent's ID, a session uses the latest version. With the ID and a version together, the session stays on that version.